**My prompt already says "Be concise." Surely there's nothing left to squeeze out of the final answer?**

There may be. In Anthropic's 20-issue triage test on Claude Sonnet 5 (August 18, 2026, prompt caching on), the two-line baseline also said "Be concise," and an explicit one-line template still used 39% fewer output tokens than it. The instruction fixes the shape, lists the allowed values, caps the reason's length, and forbids anything afterward:

```
4. Finish with exactly one line in this form: DECISION | LABEL | REASON where DECISION is one of: triage-now, needs-info, close-duplicate; LABEL is one of: bug-confirmed, needs-more-info, duplicate-candidate, feature-request, upstream-issue, perf, ui-polish; REASON is one clause under 15 words. Output nothing after that line.
```

Cost per run fell 13%, computed from the unrounded means of three runs.